**Q: My shell profile sets both `ANTHROPIC_API_KEY` and `ANTHROPIC_AUTH_TOKEN`. The token takes priority when I run `ant` against the usage analytics endpoints, right?**

It's the reverse. With both variables present, the `ant` CLI uses the API key, and the Anthropic SDK behaves the same way. To call the beta Usage and Cost Analytics API with an access token, such as one with the `org:admin` scope for a Claude Console organization, set the token variable and remove the key variable:

```bash
export ANTHROPIC_AUTH_TOKEN="<your access token>"
unset ANTHROPIC_API_KEY
```

For direct HTTP requests, the token travels in an `authorization: Bearer` header, which takes the place of the `x-api-key` header:

```text
authorization: Bearer <your access token>
```